One workspace is missing from a ski resort's spreadsheet of Claude caps. The export covers the lift-status bot and the lesson-booking assistant, but not the default workspace where early prototypes still run.

The gap comes from how the IDs were collected. The Rate Limits API reads one workspace at a time through `/v1/organizations/workspaces/{workspace_id}/rate_limits`, so it needs each ID first. The List Workspaces endpoint supplies them, but it includes the default workspace only when `include_default=true` is passed. Workspace IDs also appear under Workspaces in the Claude Console at `platform.claude.com/settings/workspaces`.

With the corrected IDs in `workspace_ids`, this Python loop reads each workspace's overrides using Admin API credentials:

```python
import anthropic

client = anthropic.Anthropic()
for workspace_id in workspace_ids:
    for entry in client.organization.workspaces.rate_limits.list(workspace_id):
        for limit in entry.limits:
            print(workspace_id, entry.group.type, limit.type, limit.value)
```